**A curl command for deleting a file on the Claude API**

*Q: curl one-liner to delete a file on api.anthropic.com?*

A: Put the file's ID in the `FILE_ID` environment variable and your API key in `ANTHROPIC_API_KEY`, then call the Claude API's Delete File endpoint:

```bash
curl https://api.anthropic.com/v1/files/$FILE_ID \
    -X DELETE \
    -H 'anthropic-version: 2026-10-21' \
    -H "Authorization: Bearer $ANTHROPIC_API_KEY"
```

The `-X DELETE` flag sets the HTTP method, and the file ID ends the URL. The first header sends `2026-10-21` as the `anthropic-version`. The second passes the key as a bearer token in `Authorization`. On success the API answers with status 200 and JSON such as `{"id": "file_011CNha8iCJcU1wXNR6q4V8w", "type": "file_deleted"}`. This command targets the direct Claude API; the cloud platforms use other base URLs and credentials.